Dispatchers at a snow-plowing company opened a new Slack channel for the north district, and Claude can't use the route service there, though it does in the south district's channel. The key hasn't changed.

The thing to check is where the Claude Tag Bundle is attached. A Bundle holds the credentials that Claude uses for outside services, but storing one is only part of the setup. The Bundle must be attached to each Slack channel or workspace where Claude should use its credentials. Here, that means attaching it to the north district's channel as well. Anyone who can work with Claude in that channel can then have Claude use the credential, so the key should grant only what Claude needs. Credentials are managed with the Claude Tag API, a beta limited to Claude Enterprise organizations.